**Any admin setting to stop Claude Desktop from keeping laptops awake, without killing scheduled tasks?**

For third-party (3P) deployments, use `keepAwakeEnabled`, which Claude Desktop v2.7032.0 (2026-09-22) added:

```
keepAwakeEnabled: false
```

With the value `false`, Claude never keeps the computer awake. The keep-awake switches also disappear from the three places where they appear: Settings, the Scheduled page and the Code tab. Scheduled tasks themselves stay on, so this key does what you want. It is separate from `scheduledTasksEnabled`, added in v2.110.0 (2026-09-15), which when set to `false` turns off scheduled tasks in Cowork and Code, hides the Scheduled page and stops existing tasks from running.